To make an AWS or Bedrock client in the Claude API TypeScript SDK v1 sign with AWS credentials, clear its key with `apiKey: null`. Code that read the Bedrock key from `client.authToken` under v0 should now read `client.apiKey` on `AnthropicBedrock`. Credential options are also checked in v1: the AWS, Bedrock and Foundry clients and `AnthropicVertex` reject any they don't authenticate with, matching the existing behavior of `AnthropicGoogleCloud`. The rejection is an `AnthropicError`.